Getting custom audio into a Zoom Video SDK session on Windows starts with registering a virtual microphone, an object that supplies audio of your choosing. The first call is `sdk->getAudioHelper()`, which yields an `IZoomVideoSDKAudioHelper*`; a null result ends the routine. Next a `VirtualMic` object is created and passed to the helper, and audio is started last.

```cpp
IZoomVideoSDKAudioHelper* audioHelper = sdk->getAudioHelper();
if (!audioHelper) return;
VirtualMic* virtualMic = new VirtualMic();
audioHelper->setExternalAudioSource(virtualMic);
audioHelper->startAudio();
```

This sequence, shown here without its error check, is the body of `StartVirtualMic()` in the Zoom plugin's "Send Raw Audio" example in anthropics/knowledge-work-plugins.